**Can I test the AWS role quietly in a DM with Claude?**

*I'd rather not clutter a channel, so I figured I'd message `@Claude` directly to try out our new Claude Tag AWS role.*

That test will fail even if the setup is correct. An AWS role is a federated connection, where Claude signs in with a short-lived identity token instead of a stored key, and Claude Tag's federated connections work only in agent sessions, such as a Slack channel. A direct message with `@Claude` is a personal session, which runs under your own account. From there, Claude reports HTTP 403 with a reason that begins `request blocked: federated connections work only in agent sessions`. Start a new thread in a Slack channel where the connection applies and test there.